Atomic metrics split an eval score into independent properties, each recorded separately. In an eval for a Claude API application, a grader might report `{correct, formatted, concise}` instead of a single holistic number that blends all three. The separate metrics are more reproducible, easier to calibrate, and diagnostic, since they show which property failed. When an LLM judge (a model used as grader) does the scoring, one judge call per property is the preferred setup.